To see a free-to-paid upgrade as a prototype, a person lists the journey in order: the dashboard with the upgrade prompt, the plan comparison page, the payment form, the confirmation, and the updated dashboard with premium features unlocked. A single new screen calls for a different description, covering what the screen is, which sections it has and how they act, like expandable settings sections beside a sidebar nav or a search result that opens a sliding detail panel. These are the two ways to brief Claude Design on a flow or a feature.